"Who cut off our billing?" a museum's finance director asks the maker of an audio-guide generator, forwarding a notice from Anthropic. The museum pays for the app's Claude usage from its own Claude organization, and the notice says that the connection has ended.

This arrangement is Claude Platform's Linked billing (in beta), and the email itself narrows the cause. Anthropic emails a customer's Admin and Billing members about an ended connection in only two cases:

* The customer unlinked the app. This email doesn't name the person who did it.
* The app's back end ended the connection through the API.

The developer can check whether the app's back end ended the connection. If it didn't, a museum member with the Admin or Billing role unlinked the app on the Linked platforms page, and the director has to ask colleagues who it was.